A freelance developer keeps an inventory of every integration she connects to Claude, with the exact name of each action it exposes. A client has asked her to work on apps made with Base44, an AI-powered app builder, so she needs the entries for that integration.

The Base44 connector for Claude lists five tools on its claude.com marketplace page:

```
create_base44_app
edit_base44_app
list_user_apps
list_entity_schemas
query_entities
```

Three of the names concern apps: `create_base44_app`, `edit_base44_app` and `list_user_apps`. The other two concern entities and their schemas: `list_entity_schemas` and `query_entities`. The page gives the names only, without parameters, so her inventory can record these five identifiers next to the listing's general description, which is that the connector lets users create, edit and manage Base44 apps directly from Claude.